`memory_path_conflict_error` is the error that the Claude API returns, with status `409`, when `client.beta.memory_stores.memories.create` (Python SDK) targets a path that already holds a memory. It applies to Managed Agents memory stores, the public-beta collections of text files that persist across sessions. The existing memory is not overwritten. The error includes `conflicting_memory_id`, which identifies the memory occupying that path.